League's pull request triage bot is a Claude-based tool built by a principal engineer at the healthcare company. It triages every pull request by two criteria: the scale of the change and the risk. According to Anthropic's Claude Enterprise case study on League, the engineer built the bot to prevent code review from becoming the bottleneck.